New nCino capabilities can become available to Claude with no reinstall of the connector. The reason lies in the tool design: only two tools are exposed, `execute` and `search`, and they discover the underlying nCino capabilities and invoke them. This two-tool arrangement belongs to the nCino MCP, the Claude marketplace connector that administrators use to manage and troubleshoot nCino configuration.